**Q: Claude apps gateway + Bedrock Mantle: supported?**

Yes. Claude Code 2.1.283, released September 25, 2026, added an upstream provider named `mantle` to the Claude apps gateway. An upstream provider is the service that the gateway sends requests on to, and `mantle` is the one for Amazon Bedrock's Mantle endpoint.

So if you want the Claude apps gateway to send its requests to the Mantle endpoint on Amazon Bedrock, `mantle` is the provider name to use. It arrived in the same release as the gateway's opt-in `load_test_mode` config block, which builds and signs requests without sending them upstream.